**Q: I've piled up a lot of notes in NotePlan over time and I'm forever losing things. If I add the Noteplan plugin from the Claude marketplace, can it look through everything, or only a note I point it at?**

It can look through everything, by the listing's account. The Claude marketplace page for Noteplan, an MCP server for the NotePlan app on macOS, says it can "Search across all notes with full-text and property filters." That names two ways to narrow a search: full-text, meaning the words in the notes themselves, and property filters. The server's tool list includes one called `noteplan_search` and another called `noteplan_filters`.